**A third way to fix model capabilities on a cloud provider connection**

When Claude Code doesn't recognize a model ID, it uses default assumptions about the context window, adaptive reasoning, and the effort parameter, and a later version may change them silently. Administrators can prevent this by routing Anthropic model IDs at their LLM gateway or by mapping an alias with `modelOverrides`. If the connection is to a cloud provider, an alternative to both exists: the administrator can declare the capabilities of the pinned model, which holds the assumptions steady from one release to the next.